**Limiting an MCP toolset**

An MCP toolset on Claude Managed Agents (beta) enables every tool its server exposes unless you change that. Set `default_config.enabled` (`defaultConfig.enabled` in Java and PHP, `DefaultConfig.Enabled` in C# and Go) to `false` and enable tools by name, which also keeps later additions off. Remove any server the agent does not use. When the agent reads MCP results or repository files, give an MCP tool that writes the `always_ask` policy in two cases: its changes cannot be undone, or text in a tool result should not suffice to run it.